An eval-driven cost-reduction search is a procedure for lowering what a Claude-powered app costs to run while holding quality equal or improving it. It is typically run during a migration from an older model and prompt to a current Claude model. The procedure has one prerequisite: an eval, meaning a repeatable test that scores the app's output quality. Each candidate configuration is measured against that eval.